**Got `max_workflow_runs_error` in Managed Agents. Most of my runs are idle. Have I used up the session?**

The session isn't used up: it can start any number of workflow runs over its life. What you hit is the cap on runs open at the same time, which is 10 by default, and idle runs count toward those 10.

A run in Claude Managed Agents (dynamic workflows, beta) is one execution of a multi-agent program that the agent writes. At the cap, the server declines to start another. The agent's tool call gets an error, and your client receives a `workflow_run.error` with `error.type` set to `max_workflow_runs_error`. To free a slot, wait for a run to end, or send a `user.message` asking the agent to stop runs.